An engineer at an elevator-maintenance company is linking its service-log server to Claude, and the office gateway decrypts outbound traffic. She searches Anthropic's registry for a separate container for the one-time setup job, finds none, and wonders where the company's root certificate belongs.

The stack for an MCP tunnel in Claude Enterprise ships as two images. `tunnel-gateway` runs both the setup component and `mcp-proxy`, the stack's own proxy. `tunnel-client` is the other image. Her office gateway is a forward proxy that intercepts TLS, and it is separate from `mcp-proxy`.

An image must trust the forward proxy's certificate authority (CA) when the forward proxy inspects that image's connections. To cover the setup component, she adds the CA to `tunnel-gateway`. She adds it to `tunnel-client` only if the tunnel client's connections are inspected as well.